**Study notes: the durations and dates behind Access Transparency log verification**

Several numbers govern how the beta Access Transparency log on Claude Platform is verified with `axt-verify`, Anthropic's open-source tool, or with a verifier of your own.

**7 days.** After its checkpoint steps, `axt-verify run` pages through Access Transparency events on the Activity Feed. Its starting point is 7 days, by `created_at`, before the newest event that the prior run read. It rebuilds each event's leaves and verifies an inclusion proof. `--overlap` sets another duration. Events older than the window are not re-checked.

**2 business days.** This is the feed's delivery time. Because the default overlap is longer, an event that arrives late or out of order still lands in a later run's window.

**The date of the run.** After a checkpoint signature failure, look up the printed key hashes, 8 hex digits each, in Anthropic's published key fingerprints. Identify the ECDSA key listed as signing on that date. If the checkpoint has its hash while `axt-verify` trusts a different ECDSA key, install the release that carries the signing key. Every other case, an unlisted hash included, is a security finding.

**The switch date.** On the day of a planned rotation, the key to look for is the old or the new one, whichever the checkpoint names.

**February 5, 2027.** Checkpoints signed from this date also have the ML-DSA-65 key's hash. It never accounts for a signature failure unless your release has that key built in.

**February 12, 2027.** Before this date, the verification checklist leaves the ML-DSA-65 key out of the required keys. A team that needs its own implementation follows that checklist with a tlog-tiles library, and the library must support ECDSA note keys.